`InstantCompactingChatSession`, the Python demo class in the Claude Cookbook's session memory compaction recipe, rewrites its session memory from start to finish on every update. Session memory here means the running summary of a long Claude conversation, and `_update_session_memory` asks Claude to return that whole summary each time new messages are folded in. Full regeneration was chosen for demonstration purposes. In practice, a developer may prefer to apply updates through a file edit.